# How to take the daily-brief agent from testing to real runs

These steps apply to the daily-brief quickstart in `anthropics/claude-quickstarts`, a scheduled Claude Managed Agents deployment that posts a morning brief to Slack, once `agents/setup.sh` has run.

1. **Load your preferences.** This script writes the file into the preferences store:

   ```bash
   scripts/seed-preferences.sh preferences.md
   ```

2. **Set the time zone in both places.** The cron fires in the `timezone` given in `deployment.md`. Separately, the deployment's first message tells the agent which zone to use for dates. Change the two together.

3. **Do a dry run.** In `deployment.md`, give the `state` memory store the setting below, then apply:

   ```yaml
   access: read_only
   ```

   The agent now posts nothing and prints the brief in its final message. It also cannot move a bookmark, the marker of where each source was last read.

4. **Start a run on demand.** `scripts/run.sh` starts one now, shows what happened and prints its cost.

5. **Clear the test state.** After testing, `scripts/reset-state.sh` empties the state store so that the first real run starts clean.

6. **Watch the budget.** Each run is capped at $5.00 by `amount: "500"` in `deployment.md`, a string counted in cents. A run that hits the cap pauses instead of failing, and in Slack that looks like silence, so check the deployment's runs in the Console if a brief does not arrive. The README suggests lowering the cap after a week of real runs.

7. **Clean up.** When you are done with the quickstart, `scripts/teardown.sh` removes all six resources.